Can Anthropic keep anything that your own key doesn't cover? It may keep specific records, under encryption that Anthropic manages, in three narrow situations. Violating Section D.4 of Anthropic's Commercial Terms of Service (or equivalent terms in your other applicable agreement with Anthropic) is one. Exigent risk of serious harm, such as imminent threats of violence, offensive cyberattacks, or CBRNE weapons development, is another. The law requiring retention, as with material reported to NCMEC under 18 U.S.C. § 2258A, completes the list. This is the limited preservation that applies outside customer-managed encryption keys (CMEK).